**What kind of organization is YMCA South Australia, and how big is it?**

YMCA South Australia is a nonprofit social enterprise, and it is one of the organizations featured in Anthropic's customer case studies for Claude for Nonprofits. It delivers recreation, aquatics, gymnastics, children's services and allied health programs across more than 65 locations in South Australia. According to the case study, it has around 1,250 staff and over $50 million in annual revenue. That revenue comes predominantly through government contracts. Relative to the network it supports, the organization runs with a small corporate services team.